Adding the Financial Services marketplace to Claude makes Anthropic's finance plugins available, and each plugin you want still has to be added. Begin with financial analysis, the core plugin whose tools and data connectors the rest share, by selecting it and choosing Add. Follow with others that suit your work, such as equity research or private equity, and connect any connectors when prompted. All of this happens on Claude's Plugins page.